A third of the code in a library's Go chatbot does nothing but shuttle messages. It sends a patron's question to Claude, notices a request to look up a book's availability, calls the catalog function, returns the result, and repeats. Each new tool makes this plumbing longer.

The Anthropic Go SDK can run that cycle itself. `BetaToolRunner`, used through the `toolrunner` package, runs tool use loops automatically. It is in beta, and it is recommended over writing the manual loop. The developer defines each tool with `toolrunner.NewBetaToolFromJSONSchema`, passes the tools to `client.Beta.Messages.NewToolRunner`, and makes one call on the resulting `runner`:

```go
message, err := runner.RunToCompletion(context.Background())
```

A manual loop still fits when a tool call needs a person's approval first, or when the program needs custom logging or conditional execution. Looking up a book needs none of those.